The Azure key for a gardening advice app shows as verified, yet the developer finds no calls from Anthropic in the vault's logs. On Claude Platform, a customer-managed encryption key (CMEK) still has to be attached to a workspace, and that step can't be undone: the key can't later be removed or replaced.

In the Claude Console, he opens the Data retention page and picks the workspace from the dropdown at the top. Under **Encryption key** he selects the key and clicks **Save**. He ticks the checkbox confirming that he has read the CMEK documentation and clicks **Confirm**, after which **Workspace settings updated.** appears. Once the key takes effect, the cloud provider's audit log shows Anthropic's calls to it. In Azure Key Vault, that trail requires a diagnostic setting for the `AuditEvent` log category.